**Q: I manage our cloud setup. For EFS on traffic through our vendor's product, I should register our bucket and key in the Claude Console, correct?**

No. Don't add cloud resources in the Claude Console for requests that go through a vendor. With Enterprise Frontier Safeguards (EFS, in beta) on those requests, your company holds its own bucket and key, but the vendor does the connecting.

After you accept the terms in Anthropic's Verification Portal, ask the vendor how to set up your bucket and key. The vendor then connects them and turns on EFS in its product. This path works only if the vendor supports EFS, so the setup instructions and the final switch both come from the vendor's side.